A QA checklist for a construction-bid analyzer says "confirmation email arrives after every approval." The item passes on the first run and fails when the tester repeats the flow with the same organization.

Nothing is broken. In Linked billing, the Claude Platform beta where a customer approves an app to bill their Claude organization, the linking email depends on the code exchange, the step in which the app's back end exchanges the code after approval:

* Approval followed by the back end's code exchange sends the email.
* Approval with no code exchange sends none.
* Approving again while still linked sends none, which explains the second run.

The email goes to the customer's Admin and Billing members and, like unlinking emails, links to their Linked platforms page. Some organizations get no emails at all, so the checklist shouldn't treat the email as proof of linking.